`tunnel.connectTokenSecret` is the Helm value from which you record the old connect token Secret's name when you store a new connect token while correcting a Claude Enterprise MCP tunnel domain or ID. During cleanup, delete the old Secret with that recorded name. Do this only if a new connect token was stored. Keep the `mcp-tunnel` Secret, or its equivalent if the install has another name. Research preview tunnels use this procedure on release 3.0.0 or later.